> There are a lot of event types. For a simple progress log of workflow runs in Python, which ones are the minimum?

Three cover it in Claude Managed Agents (beta). `workflow_run.created` carries `workflow_run_id`, `name`, and `phases`, each phase having an `id` and a `name`. `workflow_run.phase_started` carries `workflow_run_phase_id`. `workflow_run.status_ended` carries `result.type`.

```python
phase_names: dict[tuple[str, str], str] = {}

for event in stream:
    match event.type:
        case "workflow_run.created":
            for phase in event.phases:
                phase_names[event.workflow_run_id, phase.id] = phase.name
            print(f"Run started: {event.name}")
        case "workflow_run.phase_started":
            phase_id = event.workflow_run_phase_id
            key = (event.workflow_run_id, phase_id)
            print(f"  Phase: {phase_names.get(key, phase_id)}")
        case "workflow_run.status_ended":
            print(f"Run ended: {event.result.type}")
```

Names are stored under the pair of run ID and phase ID. The fallback in `phase_names.get(key, phase_id)` is there because the API doesn't guarantee that a phase event's ID appears in `phases`; in that case the log shows the raw ID.